Results from a backtest, which runs a strategy over past market history, are not a prediction of future returns. That warning accompanies a Claude marketplace plugin for Hyperliquid perpetual futures strategies, together with the statement that the product offers neither investment advice nor recommendations. Its stated role is measurement of strategies that the user has designed. The plugin is Keel, and both points come from its own marketplace listing.